**Branch or tag (optional)** is a field on the **Source** step of a plugin submission to Anthropic's directory. It sets the branch or tag that the directory follows for new versions, which the developer portal calls the tracked branch or tag. An empty field means the directory follows the repository's default branch. A tag stays on its commit until the developer changes the tag.